`/model`, `/effort`, `/fast`, `/color`, and `/rename` accept their value as an argument in Claude Code's non-interactive `-p` mode, for example `/model sonnet`. In the same mode, `/mcp` with no argument prints a text summary of MCP server status. These forms follow each command's availability notes.

```bash
claude -p "/model sonnet"
```